**Q: All I want is Claude hooked up to PubMed and ChEMBL. Can I add only the Life sciences plugins and skip the other set?**

You need both. **Claude Science: Life sciences** requires the **Claude Science: Research and analysis** set, so add the two together when you set up Claude Science at claude.ai/science.

Life sciences is the right choice for those databases. It connects Claude to PubMed, bioRxiv, ChEMBL, Clinical Trials, and other research databases, and it contains plugins for genetics, proteins, drug research, and other life sciences fields. Research and analysis, the set it depends on, is the general **Claude Science** plugin for any field, with skills for analyzing data, checking papers, and making figures.